**Changing one memory tool or all of them for a Bedrock agent**

Memory tools of a Claude Managed Agents agent on Amazon Bedrock (beta) start out enabled and under the `always_allow` permission policy. Settings meant for the whole `memory_toolset_20261030` toolset belong in `default_config`. An exception for a single tool, in `enabled` or `permission_policy`, takes precedence over that default; it names the tool in `name`, may repeat the same value in `type`, and cannot appear twice for one tool. Such exceptions are listed in `configs`.

```json
{
  "type": "memory_toolset_20261030",
  "configs": [
    {"type": "memory_append", "name": "memory_append", "enabled": false}
  ]
}
```